A federation rule in the Claude API cannot have its issuer changed. This matters when archiving a federation issuer (a registered external OIDC identity provider): the Archive Federation Issuer endpoint returns 400 while live rules reference it, and those rules cannot simply be edited to use another issuer. The administrator archives the referencing rules first, or recreates them against another issuer.